A developer who wants worked outlines of Zoom apps built on Rivet can compare five cases. One is a standup bot for Team Chat with channel intelligence, and another automates admin work for an ISV. A third covers Video SDK API operations and recording, a fourth deploys an event receiver on AWS Lambda, and the last routes events for multiple tenants. All five appear as high-level scenarios in the rivet-sdk skill of the Zoom plugin, kept under `partner-built/zoom-plugin` in the anthropics/knowledge-work-plugins repository on GitHub.